**A CVP access level with no default user cap**

An organization that wants a large team working under its Cyber Verification Program grant from Anthropic faces no default ceiling on approved people at one access level. Each of those Approved Users still has to sign in as themselves, because shared sign-ins, seats, and sessions are not permitted. The access level that comes without a default cap on Approved Users is Defense Access.